The `low` effort setting, effort being the Claude Platform control that trades cost for intelligence on a request, cut cost per task by a third to a half with Claude Fable 5 in Anthropic's measurements. The quality given up was 1 to 3 points. This result covers four benchmarks: WideSearch, DeepWideSearch, BrowseComp and GDPval, and it applies to Claude Fable 5 on those tests.